On `/v1/messages`, the field `error.details.error_code` explains why the Claude API refused a request billed to a customer through Linked billing (beta). Its values include these:

- `user_profile_billing_not_authorized`, which can occur while a new connection is still in its first 10 seconds or so.
- `user_profile_not_billable`, which can mean that the customer's organization can't be billed.
- `linked_organization_spend_limit_reached`, for a reached cap or spend limit, or no credit that can pay.

Other codes exist beyond these three.